Omar is a paralegal whose team keeps a running list of filings to check, and every item needs a verdict by the end of the week. He usually spends hours matching list entries to files before any real checking begins.

Claude Tag can work through such a list from a Slack request. Omar points it at the list and at the place where the filings are stored:

```text
@Claude work through this week's filing list in the shared folder. For each item, find the matching filing, check it against the list's criteria, and post its status and what's missing.
```

Both names matter. Giving the list together with the folder narrows Claude's search to the documents that are relevant. Claude reads them through the channel's connected docs tool and posts each item's status in the thread.